A developer at a nonprofit that runs a volunteer-scheduling site wants a daily chart of the team's Claude Code use. Worried that each query adds to the bill, he fetches data only once a month and samples a handful of days.

He can drop the rationing, since calls to the Claude Code Analytics API are free. This Admin API endpoint returns daily aggregated Claude Code metrics for usage on the Claude API, and requesting them carries no charge. The `estimated_cost.amount` values in responses, given in US cents per model, describe the Claude Code usage being reported rather than a fee for the request.

A daily job can call `/v1/organizations/usage_report/claude_code` with `starting_at` set to the previous UTC date, using a Console Admin API key. It can also request each skipped day, following `next_page` whenever `has_more` is `true`.